Entries in `allowed_domains` and `blocked_domains`, the domain filters for `web_search` and `web_fetch` in Claude Managed Agents, are plain hostnames. `example.com` is valid. `https://example.com` is refused for its scheme, `example.com:443` for its port, and `*.example.com` for its wildcard. Letter case makes no difference, and one trailing `/` is ignored.

```json
{
  "type": "web_fetch",
  "name": "web_fetch",
  "enabled": true,
  "allowed_domains": ["example.com"]
}
```